# MCP TypeScript SDK v1 and v2 Compared

The TypeScript SDK for MCP (Model Context Protocol) comes in two major versions, according to Anthropic's mcp-builder skill, a guide for building MCP servers. The skill says to pick one version before writing code.

| | v2 | v1 |
|---|---|---|
| Package | `@modelcontextprotocol/server` | `@modelcontextprotocol/sdk` |
| Status | Current stable release | Bug and security fixes only |
| When to use | New servers | Only when the project's `package.json` already depends on `@modelcontextprotocol/sdk` |
| README | `main` branch | `v1.x` branch, for v1 projects only |

Each version has its own reading material. The v2 README is at `https://raw.githubusercontent.com/modelcontextprotocol/typescript-sdk/main/README.md`, and the full v2 docs index is `https://ts.sdk.modelcontextprotocol.io/v2/llms.txt`. The v1 README is at `https://raw.githubusercontent.com/modelcontextprotocol/typescript-sdk/v1.x/README.md`. Python servers fall outside this comparison, and for them the skill points to `https://raw.githubusercontent.com/modelcontextprotocol/python-sdk/main/README.md`.

The two versions are not to be combined in a single project. The skill's reason is that v1 code samples don't apply to v2. A sample can be recognized as v1 by its imports, which come from `@modelcontextprotocol/sdk/...`.

A project that already depends on v1 has two options under the skill's guidance. It can stay on v1, or it can move to v2 with a codemod, a tool that migrates the project's code from one version to the other:

```
npx @modelcontextprotocol/codemod@latest v1-to-v2 .
```